A contributor who has time for Model Context Protocol (MCP) infrastructure work can take on tasks as availability allows, and those tasks are tracked as GitHub issues in the relevant repositories. Priorities, owners, status and target dates are intended for a shared GitHub Project board, which is planned and will be linked after its creation. This is how the MCP Infrastructure Working Group organizes its work.